# Design note: renaming versus deleting a Claude Academy completion badge

A completion badge on Claude Academy, Anthropic's learning site, carries a name and a public verification link that lets anyone confirm the badge is genuine. Renaming and deleting treat that link very differently.

**Where the name comes from.** When a learner passes the final required quiz of a course, Academy issues the badge automatically and fills in their Claude account name. If it can't pre-fill a name, the badge may not be on the Your learning page yet. The learner then opens the course, claims the badge and types the name. Quiz passes are stored in the meantime, so the delay loses nothing.

**Renaming preserves the link.** To correct or update the name, open the badge on Your learning and choose "Edit name". This is allowed at any time. The verification link stays identical, so every place where it was already shared keeps working.

**Deleting breaks the link.** Learners can't yet remove a badge themselves. They message support through the support messenger in the corner of the page, and support performs the deletion. It is permanent, and the shared link stops working. Course progress survives, which means a new badge can be claimed later, but that badge gets a new link.

**What follows for a wrong name.** A misspelled or outdated name calls for "Edit name". Deleting and reclaiming would require a support request and would leave previously shared links dead.